**Q: Checking my understanding of the marketing plugin's performance-report skill: CTOR divides clicks by opens, while email CTR divides by deliveries. Correct?**

Yes. In this skill from Anthropic's knowledge-work-plugins repository, click-to-open rate (CTOR) is unique clicks / unique opens, benchmarked at 10-20%, and it measures email content quality among the people who opened. Click-through rate (CTR) is unique clicks / emails delivered, benchmarked at 2-5%, and it reflects content relevance and how effective the call to action (CTA) is. Open rate shares the CTR denominator: it is unique opens / emails delivered, with a 15-30% benchmark, and the skill treats it as a measure of subject line and sender effectiveness.